**Q: One of my households holds a lot of alternatives and their review is coming up. Can Claude for Financial Advisors pull that together so I'm not logging into each platform?**

The skill for that job is `alts-brief`. It prepares a meeting-ready alternative-investments brief ahead of a review. The subject of the brief can be a client, a household, an IRA, a trust, or a named account, so a household like yours fits. To build it, `alts-brief` pulls the alts book, the alternative-investment positions, from the alts platforms iCapital, Addepar and CAIS. As with the rest of the Claude for Financial Advisors plugin, Claude assembles and presents the information, and you make the recommendation.